**The `text/plain` content type for .csv and .md uploads**

An explicit `text/plain` content type lets files that are already plain text, such as .csv and .md files, be uploaded through the Claude Files API. Plain text files are referenced in Messages API requests with a `document` block. Uploading is one of two options: the file's content can also be included directly in the message. In the Python SDK, the content type is the third item of the `file` tuple:

```python
import anthropic

client = anthropic.Anthropic()
uploaded = client.files.upload(
    file=("notes.md", open("notes.md", "rb"), "text/plain"),
)
```